A dental practice texting appointment reminders may not want the message to mention the treatment, and advice about the visit should come from the dentist rather than from the reminder. To get that result from Claude in an app on Claude Platform, the developer writes down what the reply has to stay within and what it must omit. These content limits have a name among the three parts of a well-made prompt: constraints.